**Q: Won't hiding most of my MCP tools from the model make it worse at choosing the right one? I figured showing everything was safest.**

It can go the other way. The three-layer progressive discovery pattern for Model Context Protocol (MCP) hosts can improve tool selection accuracy, because the model focuses on a few relevant tools instead of scanning hundreds of irrelevant ones. It also reduces token usage dramatically.

The tools remain reachable through the three layers. In the catalog layer, the model searches with `search_tools` and gets names with brief descriptions. In the inspect layer, it fetches one tool's full definition. In the execute layer, it calls that tool with full knowledge of its interface. Showing everything remains fine for a small tool set whose definitions take up little of the context window.